Sliced model files for a large print order sit in the working folder of one agent session at a 3D printing service. The developer has been reading paths out of the session history and hoping to rebuild the files by hand.

On a self-hosted Claude Managed Agents server, the files can be taken straight from the session's `/workspace` volume, the storage that holds its working files. The volume's name depends on the deployment:

| Deployment | Volume name |
| --- | --- |
| Docker Compose | `<project>-ws-<session-id>` |
| Kubernetes | `workspace-<sandbox-name>` |

Mount the volume read-only and copy from it. If the session's container or pod is still running, copying the files out of it works as well. Either way, use a tool that doesn't follow symbolic links, such as `tar`, and unpack the copy in an empty folder.